Claude Fable 5.1 is a poor match for a strict Markdown-minimizing prompt, meaning a long set of rules that restricts lists, bold, italics and similar formatting. The model is already sparing with formatting, and a prompt of that strictness can suppress structure the content needs. Two options are recommended: delete the prompt altogether, or replace it with a shorter formatting rule.